A 400 from `sessions.create()` in Claude Managed Agents appears when `limited` networking blocks one of the agent's MCP server hosts. The absence of that error says little about other external access. A wrong credential, or a blocked host that the agent reaches only from the sandbox at run time, fails on first use. Jobs relying on MCP servers, credentials or locked-down hosts should send one cheap probe turn and verify the reply before the real kickoff. Jobs with no external dependencies skip the probe.